The content lead at a bicycle repair chain suspects that other shops appear for searches her site misses entirely, but she does not know who those shops are. She also wants actual ranking positions, and a check of her site for problems.

The OpenRush plugin in the Claude marketplace addresses each point. Its listing says that Claude, once connected to OpenRush, can pull real ranking data from two places: live Google SERPs (search engine results pages) and a full search index. The listing also says that Claude can find her competitors and keyword gaps, and audit a site for issues. So, by the listing's account, she can learn who the rival shops are, see where her keyword coverage has gaps, and have her site checked. All of these abilities depend on OpenRush being connected to Claude.